A privacy counsel at a company serving both bank customers and schools has just refreshed the website privacy policy and wonders whether that one document is all her weekly check needs to cover.

The policy-monitor skill, part of the privacy-legal plugin in Anthropic's claude-for-legal GitHub repository, treats it as only one notice. Federally regulated practices require a separate, sector-specific notice, and the website policy does not substitute for it. The skill reads the `## Regulatory footprint` section of the plugin's config, which lists the legal regimes in scope. When that list includes a sectoral regime such as GLBA, HIPAA, FERPA or COPPA, the sweep compares practice against that regime's notice in addition to the website policy. If no such notice has been configured, the sweep flags its absence. She starts the sweep with:

```
/privacy-legal:policy-monitor
```